A new hire at a ticket-resale marketplace is told to review the refund agent's source for slowness, and she fills a page with notes on variable names and database indexes. A review aimed at Claude API latency has a narrower target. She should read the request-building code and the agent loop to answer four questions:

1. What does each call send, and is it cached?
2. How many calls does one refund take, and what happens between them?
3. What does the model write, counting its thinking as well as the visible reply?
4. What does the customer see during the wait?

The answers point toward levers. A long prompt read again on every call suggests prompt caching, and output that is mostly thinking suggests lower effort. The review is unbilled, and it produces proposals only: seconds come from timing.